**Three protections for GitHub Actions jobs that call Claude in the Claude Agent SDK TypeScript repository**

The GitHub repository anthropics/claude-agent-sdk-typescript belongs to the Claude Agent SDK, which lets developers programmatically build AI agents with Claude Code's capabilities. Its CLAUDE.md file is addressed to Claude Code and other coding agents working in the repository, and its subject is security hardening for GitHub Actions.

According to that file, workflow jobs in the repository that call Claude run with three protections, and an agent that adds or edits a workflow must keep all three.

The first is the egress-firewall runner. A job that calls Claude declares:

```yaml
runs-on: ubuntu-24.04-firewall
```

This is a GitHub-hosted runner that filters the job's outbound (egress) network traffic. CLAUDE.md says not to move a job that calls Claude to another runner.

The second is the network allow list, kept in `.github/egress-firewall.yaml`. It names the hosts that those jobs may reach, besides any that GitHub's firewall allows by default. An agent that adds a host is told to follow the header of that file.

The third is auto permission mode. Every step that runs the Claude Code action passes `--permission-mode auto` in `claude_args`. The rule covers two kinds of step: those with `uses: anthropics/claude-code-action`, and those that use a local action with a `claude_args` input.

The first two protections concern the network: the runner filters a job's outbound traffic and the allow list names the permitted hosts. The third concerns the tool calls that Claude Code makes during a step.